**`CLAUDE_CONFIG_DIR` for multiple Claude Code accounts**

`CLAUDE_CONFIG_DIR` is an environment variable that points Claude Code at a configuration directory when `claude` starts. Giving each account its own directory keeps several accounts, such as work and personal, signed in at once. Every directory has its own settings, session history, and claude.ai login or API key.

```bash
CLAUDE_CONFIG_DIR=~/.claude-work claude
```

One exception applies: separate directories don't keep apart two Claude Console sign-ins made without an API key, because Claude Code stores that kind of sign-in outside the configuration directory.